The credentials encryption key of a self-hosted Claude Managed Agents server, `CMA_STORE__CREDENTIALS_ENCRYPTION_KEY`, protects the credentials that the server stores. During a Kubernetes install it is generated into the shell variable `ENCRYPTION_KEY` and written to the Secret `cma-server-keys`. Print it and save a copy somewhere outside the cluster, since a restored database needs it:

```bash
echo "$ENCRYPTION_KEY"
```